**From goal to advisor model**

Holding total cost about level, or lowering it, on complex tasks that Sonnet handles today points to consulting Opus. Getting the maximum quality improvement for that same Sonnet workload points to Claude Fable 5.2. Stepping up intelligence from Haiku points to Opus or Fable, at a price above Haiku alone and below a move to a larger working model. In each case the current model remains the executor and the stronger one is attached through the advisor tool, a beta Claude API feature. Outcomes vary by task and need testing.